**Q: Am I right that Anthropic's doc-coauthoring skill ends by showing your draft to a Claude that knows nothing about the project?**

That's correct, and it is the last of three stages. The doc-coauthoring skill, a set of instructions in the anthropics/skills GitHub repository, tells Claude to act as an active guide through all three. In Context Gathering, the user provides all relevant context while Claude asks clarifying questions. In Refinement & Structure, each section is built iteratively through brainstorming and editing. In Reader Testing, the stage you are thinking of, the doc is tested with a fresh Claude that has no context. The purpose of that test is to catch blind spots before other people read the document.